One request and response can be cut from a computer use session whenever Claude's group of `computer_toolset_20260801` actions finishes on something other than `screenshot`. Rather than replying with text alone and waiting for Claude to request a view of the desktop, the application takes the screenshot on its own initiative. It goes into the `content` array of the final result in that batch, as an extra `image` block:

```json
"content": [
  { "type": "text", "text": "OK" },
  {
    "type": "image",
    "source": { "type": "base64", "media_type": "image/png", "data": "iVBORw0KGgo..." }
  }
]
```